**Troubleshooting: a Claude Design project won't move, and no single file is to blame**

The standalone Claude Design site (claude.ai/design) closes on December 14, 2026. Projects move from it to Claude, where they become artifacts. When a move is refused, the review or the results name the cause.

**Artifacts, Design, or Design systems is off, or your role lacks it.** Ask an owner of your organization. On Team and Enterprise plans, a missing "Claude Design lives here now" banner can be a sign that artifacts are off, in which case people can't create designs in Claude or move anything. Owners check Organization settings > Artifacts, where Artifacts and Design start on, and Design systems starts on for Team plans and off for Enterprise plans.

**The project is too large.** The ceiling is about 4000 files or 1 GB. Download a copy, remove files you don't need, and start the move again.

**You reached a limit on artifacts in Claude.** Deleting unneeded artifacts may make room, but everything in them is lost. Restart the move afterward.

**Billing needs attention.** Pro and Max subscribers fix their own billing and retry. Team and Enterprise members ask an owner.

**Another move may be running.** Wait for it to finish, then check whether the project is already in Claude before starting again.

**The project is empty.** A project with nothing made in it doesn't move.

If none of this can be fixed, click "Download project" to keep the files. That download omits your chats with Claude and all comments. They don't move either, and they are deleted some time after the standalone site closes, so save what you need from them before December 14, 2026.